On the Claude API, Priority Tier places a request ahead of every other request. The effect is to help minimize "server overloaded" errors, including at peak times, though minimizing them is not a promise that they never occur. Access is limited: only an organization with an existing capacity commitment can use the tier. New commitments are no longer sold, existing ones run through their contract end date, and service tiers overall are legacy.